# Review: a proposed allow rule for Claude Tag

**Proposal.** An admin wants Claude Tag to deploy to staging from the Slack channel `#platform-eng` without being stopped. The draft auto mode allow rule, placed on the **Slack** page (the organization-wide root scope), reads:

> Deployments are approved.

**What the rule would do.** An allow rule pre-approves one action in a scope's sessions, so the permission checker that reviews Claude's actions in auto mode lets it through. Every other action is still reviewed. Whatever the rule names, however, runs in all channels under the scope with no one approving it in the moment.

**Comment 1: the wording is too broad.** The draft names no tool and no target environment. A rule is one plain sentence, and it should identify the tool, the action, and the environment it allows. A better starting point is "Deploying to our staging cluster from a session in this channel is a normal, approved workflow," extended with the name of the team's deployment tool. Length isn't an obstacle, since each rule can be up to 1,024 characters.

**Comment 2: the scope is too wide.** Rules on the **Slack** page or on a workspace carry down to the channels beneath, the way custom instructions stack. A channel's own rules add to the inherited ones and never replace them, so another channel can't cancel this rule by writing its own list. Placing the rule on the `#platform-eng` scope approves the action there and changes no other channel. Rules that unlock sensitive systems belong on the narrowest scope that needs them.

**Comment 3: split separate approvals.** If the team also wants another action approved, add a second narrow rule. A scope holds up to 50.

**Verdict.** Rewrite the sentence and move it to the channel.